To update a system prompt or tool list without hitting a 400 over stale reasoning, strip that reasoning from the messages before creating the new message thread (beta) on the Claude Messages API. The cost is that the model replies without access to it. This step matters on Claude Opus 5.5 and 5.6, Claude Sonnet 5.5 and 5.6, Claude Haiku 5.5, Claude Fable 5.1 and 5.2, and Claude Mythos 5.1 and 5.2. The content to remove is every `thinking` block and every `redacted_thinking` block.